A hotel's housekeeping planner, written in Java, fires off a yes-or-no reply for every action its agent takes, on the theory that extra replies can't hurt. The duty manager's phone buzzes all morning.

Claude Managed Agents marks the calls that want a reply. Each tool-use event has an evaluated permission, and a tool confirmation (the client's allow or deny) goes out only when that value is `ASK`:

```java
BiConsumer<String, Boolean> confirm = (toolUseId, allow) ->
    client.beta().sessions().events().send(session.id(), EventSendParams.builder()
        .addEvent(BetaManagedAgentsUserToolConfirmationEventParams.builder()
            .toolUseId(toolUseId)
            .result(allow
                ? BetaManagedAgentsUserToolConfirmationEventParams.Result.ALLOW
                : BetaManagedAgentsUserToolConfirmationEventParams.Result.DENY)
            .build())
        .build());
var ask = Optional.of(BetaManagedAgentsAgentEvaluatedPermission.ASK);

// inside the event loop
if (event.isAgentToolUse()) {
    var call = event.asAgentToolUse();
    if (call.evaluatedPermission().equals(ask)) confirm.accept(call.id(), approve(event));
}
```

Here `confirm` sends the confirmation, and `ask` is wrapped in `Optional` for the comparison. The developer writes `approve`, which asks the manager or applies a rule, and which should deny when the run is unattended.